A developer built a tool that answers questions about aircraft maintenance manuals. On Claude Haiku 4.5, a full manual set of about 600k tokens didn't fit in one request, so the tool chops the manuals into pieces and stitches partial answers together.

Claude Haiku 5.5 has a context window of 1M tokens, compared with 200k on Claude Haiku 4.5, so far more material fits in a single Claude API request. The output ceiling has doubled as well: Claude Haiku 5.5 can return as many as 128k tokens, where Claude Haiku 4.5 stopped at 64k.

Two things belong in the plan. Long prompts on Claude Haiku 5.5 are billed at higher, long context prices. The manuals also need recounting, because the same text comes to approximately 30 percent more tokens on Claude Haiku 5.5 than on Claude Haiku 4.5.